**Working out what a member can actually do**

When someone in a Claude Enterprise organization belongs to several groups whose roles grant different things, their real access can be hard to see. A read-only view merges it all, listing connectors, admin permissions, and capabilities and naming the role behind each. It is available for groups too. Find the relevant row on the Members or Groups page of Organization settings, click "⋮" at the right, and choose "View effective role." Members with a built-in role (User, Admin, Owner, or Primary Owner) don't have this option.